# Troubleshooting threads in a Claude Code project

These entries apply to Claude Code Projects (public beta; Pro, Max, Ultra, Team and Enterprise plans), where Claude starts a thread for each task and threads report back to the project conversation. A thread runs as a cloud session unless you let Claude run it on your computer through Remote Control, which links claude.ai to a Claude Code session on your machine. Claude starts and tracks both kinds.

## A thread shows as running, but nothing new appears in the conversation

**Likely cause:** the thread is usually still working. Claude doesn't post each step a thread takes. A new cloud thread also provisions its cloud environment before Claude begins, so its first update takes a moment.

**What to do:** open the thread to see what it's working on. If it is waiting on a permission prompt, answer the prompt there, in the thread.

## Edits are missing after a cloud thread continued

**Likely cause:** a cloud thread's sandbox pauses between turns and resumes when the thread continues. When the sandbox can't be resumed, the thread picks up from a fresh clone, and uncommitted changes can be lost.

**What to do:** on long tasks, tell Claude to commit and push work in progress.

## A short follow-up to an old thread used many tokens

**Likely cause:** an idle thread re-reads its whole conversation when a follow-up reaches it.

**What to do:** when a thread has been idle longer than the cache lifetime, ask Claude to start a fresh thread for new work. The fresh thread can use less than waking the old one.